How Claude participates in a Slack channel is a Claude Tag choice that lives on the channel alone. It is never inherited from another settings level, which is why a workspace always shows null for it. Until a channel stores a value it also reads null, and Claude goes by the mode picked in Slack or, when none was picked, `automatic`. Once stored, the value may be switched among `always_awake`, `automatic`, `mention_only` and `thread`, but it cannot be cleared. The setting is `reply_mode`, which the Anthropic Terraform provider returns through `anthropic_beta_claude_tag_slack_channels`.